A counterparty that already appears in the renewal register raises a question whenever a new renewal record arrives for it: does the record replace the old entry because the agreement was renewed, or does it describe a second agreement? Claude is instructed to put that question to the user. Records of this kind come from the saas-msa-review and vendor-agreement-review skills after they spot a renewal clause, and they get appended to the register. This ingest step is Mode 1 of renewal-tracker, a skill in the commercial-legal plugin of Anthropic's claude-for-legal repository.